# How to set the version, profile and Workspace headers on `POST /v1/messages`

`POST /v1/messages` is the Claude Messages API endpoint that takes a list of text and/or image messages and returns the model's next message, whether for a single query or a stateless multi-turn conversation. Three optional string headers control the API version, the attribution and the Workspace of a call.

1. **Choose an API version.** Send `anthropic-version` to name the version of the Claude API that the request should use.

2. **Ask whose behalf you are acting on.** When the call is made for a party other than your own organization, add `anthropic-user-profile-id`. Its value is the user profile ID that the request is attributed to.

3. **Check how many Workspaces your credential can reach.** A credential that can act on more than one Workspace uses `anthropic-workspace-id` to pick the one for this request. The value is a Workspace ID such as `wrkspc_011CZkZaBF1tNoB5wlCeusgy`. If the credential belongs to one specific Workspace, the header can be left out. Should you send it anyway, the ID has to be that same Workspace.

With all three set, this part of the request looks as follows. The values in angle brackets are placeholders, and other headers are not shown.

```http
POST /v1/messages
anthropic-version: <api-version>
anthropic-user-profile-id: <user-profile-id>
anthropic-workspace-id: wrkspc_011CZkZaBF1tNoB5wlCeusgy
```

A service that calls Claude only for its own organization, with a credential tied to one Workspace, has no need for the second or third header.